# The deadline for getting a SEP into an MCP release

To make it into a Model Context Protocol (MCP) specification release, a SEP, meaning a specification proposal, has to reach Final status and be merged no later than 2.5 months before the release date. Review ends at that point and the contents of the release are settled. Authors can see the outcome in two things that release managers publish: the frozen scope and a list of the proposals that were deferred. This deadline is called the soft freeze.